Someone who wants to analyze, debug, and manage Vercel projects and deployments with Claude can find a connector for that job in the Claude marketplace. The entry is titled Vercel and can be added to Claude from its listing page. Behind it is Vercel MCP, which the listing identifies as the official MCP server from Vercel itself.